**Troubleshooting Claude for Outlook on Windows and the web**

Claude for Outlook is the add-in that brings Claude into the Outlook inbox and calendar. Find the symptom that matches yours.

**No Claude button in classic Outlook on Windows.** Check the View tab: the Reading Pane must be set to Right or Bottom, because Microsoft states that add-ins are unavailable with other settings. Select a message and look on the ribbon's Home tab, then under All Apps, which the Simplified Ribbon places behind the ellipsis button. When the message is in a separate window, check that window's ribbon.

**You cannot install the add-in.** Your organization's Microsoft 365 administrator may have to let you install store add-ins, or deploy Claude for Outlook for you.

**Triage, search, or free/busy lookups do not work.** Features like these look beyond the email you have open, so they need a one-time approval to read your mailbox. In some organizations, only an administrator can give it.

**Claude cannot search the mailbox, read attachments, or change an open draft.** Check a version number. In Outlook on the web, these problems may occur with Chrome or Microsoft Edge at version 137 or earlier. In Outlook on Windows, they may occur when the Microsoft Edge WebView2 Runtime, the component Outlook uses to show add-ins, is at version 137 or earlier.

**Chat history and uploaded skills are gone.** Following the September and October 2026 Microsoft 365 updates on Windows, some users found both missing in the Claude add-in. Anthropic was working with Microsoft to solve the issue.